**The hybrid approach to message processing**

The hybrid approach, labelled "Our Solution" in the Windows message loop guide of the Zoom plugin for Claude, combines non-blocking `PeekMessage` processing with custom exit conditions. The guide applies it to both the authentication wait and the main loop of a Zoom Windows SDK app. The main loop sets `g_exit = true` on `WM_QUIT`, does other work, and sleeps 100 milliseconds per iteration.

```cpp
while (!g_exit) {
    MSG msg;
    while (PeekMessage(&msg, NULL, 0, 0, PM_REMOVE)) {
        if (msg.message == WM_QUIT) {
            g_exit = true;
            break;
        }
        TranslateMessage(&msg);
        DispatchMessage(&msg);
    }
    ProcessVideoFrames();
    std::this_thread::sleep_for(std::chrono::milliseconds(100));
}
```